Among the ways to save context on the Claude API, the tool search tool targets the tool definitions themselves. Those definitions are part of the request, and everything in a request counts toward the context window, the working memory that holds conversation history and new output. The tool search tool lowers that consumption by deferring tool definitions. Anthropic's Manage tool context guidance also covers reducing the context that definitions use.